`This server isn’t set up for sign-in` is a message on the sign-in page of Claude Desktop on third-party (3P) when it's used with an LLM gateway. It comes with this entry in `main.log`, in the app's logs directory:

```
gateway SSO: server does not advertise device_authorization_endpoint
```

Together they mean that the app couldn't read the `inferenceGatewayOidc` value, a single sign-on configuration key. It then fell back to treating the gateway itself as the sign-in server.